**Q: We're six developers on one repo, and everyone has wired up their Claude Code tools a bit differently. Can we define our MCP servers once for the whole team?**

Yes, add them at project scope. Claude Code keeps a project-scoped MCP (Model Context Protocol) server in a `.mcp.json` file at the root directory of the project, and the server loads only in that project. Commit `.mcp.json` to version control, and each person on the team gets the same MCP tools and services. Expect one extra step: in interactive sessions, Claude Code asks for approval before it uses servers from a `.mcp.json` file.